The sprint board for a sheet-music arranging service lists three tickets for its Claude Managed Agents notification route: prove that the sender is Anthropic, turn away stale messages, and convert the body into a usable object. Three days are budgeted.

A single SDK call covers all three tickets. For a Managed Agents webhook delivery, `client.beta.webhooks.unwrap()` verifies the HMAC signature, rejects payloads more than about 5 minutes old, and returns the parsed event. With the Python SDK and Flask:

```python
try:
    event = client.beta.webhooks.unwrap(
        request.get_data(as_text=True),
        headers=dict(request.headers),
    )
except Exception:
    return "invalid signature", 400
```

It takes the raw request body and the untouched headers, and it reads the `whsec_` secret from `ANTHROPIC_WEBHOOK_SIGNING_KEY`. If the team later writes the route in another SDK language, the thing to look up is that language's `beta.webhooks.unwrap` binding. Verification should not be hand-rolled in any language.